**New to OAuth here. Why does it matter *where* I read the saved `state` from, as long as it matches something?**

A match only helps if it ties the callback to this particular browser. In Sign in with Claude (beta), `state` is a random value that your back end stores with the browser's session before redirecting. Suppose you use the callback's `state` to look up a pending sign-in instead. A forwarded link can then sign your user in as someone else. Read the stored value from the requesting browser's own session and compare the two.

When `state` or the issuer parameter `iss` is missing or wrong, go no further. Redirect to an error page, which keeps the authorization code from sitting in the address bar.